**"Set benchmarks for the progress that matters to you" in AI Fluency for Scientists (beta)**

"Set benchmarks for the progress that matters to you" is the last part of the Claude Academy course AI Fluency for Scientists (beta). It gives learners a repeatable way to measure whether AI is getting better at the tasks they care about, since new models come out often and their public scores say little about one's own work. Learners also decide in advance what they will do when a model is better.